**Q: Zoom Electron Meeting SDK: auth has to finish before join, correct?**

Correct, according to the Join Meeting Pattern example in the partner-built Zoom plugin, which lives in Anthropic's knowledge-work-plugins repository on GitHub. Step 2 of its flow reads "Ensure SDK auth completed." Only at step 3 does the app call the join/start meeting API, which it does through the meeting service. The ordering covers both forms of that call, so SDK authentication comes first whether the app is joining a meeting or starting one.